**`seedReadState()` resolved without an error, so the file is marked as read, right?**

Not necessarily. In the TypeScript Agent SDK (v0.2.83 or later), the promise from the `Query` method `seedReadState(path, mtime)` resolves whether or not the file was marked, so a resolved promise doesn't tell you which happened.

The outcome depends on `mtime`. Pass the file's modification time at the moment of the earlier read, in whole milliseconds since the epoch, for example `Math.floor(stat.mtimeMs)`. If the file on disk changed after that time, Claude Code skips the mark, which is the mark that keeps a later Edit from failing with `File has not been read yet`. Record the timestamp when the original read happens so that you have the right value to pass later.